Claude Fable 5 costs more per token than the four current Claude models listed with it here. Base prices per million tokens, input / output, are:

| Model | Price |
| :---- | :---- |
| Claude Fable 5 | $10 / $50 |
| Claude Fable 5.2 | $8 / $40 |
| Claude Opus 5.6 | $4 / $20 |
| Claude Sonnet 5.6 | $2 / $10 |
| Claude Haiku 5.5 | From $0.10 / $0.50 |

Requests sent through the Batch API are 50% off, on input and on output.